# Design note: converting between MCP and Anthropic types in Kotlin

A Kotlin client that lets `claude-haiku-5-5` use tools from a Model Context Protocol (MCP) server sits between two libraries: the MCP Kotlin SDK and the Anthropic Java SDK. This note describes how tool definitions travel toward the model and how tool arguments travel back to the server. It applies to protocol version 2025-11-25, supported by the latest stable Kotlin SDK; such a client cannot connect to a server that accepts only 2026-07-28.

## Definitions: server to model

On connecting, the client calls `mcp.listTools()` and rebuilds each tool as `ToolUnion.ofTool(Tool.builder()...)`, copying its name and description. The input schema, which describes the tool's arguments, is assembled from three parts:

```kotlin
Tool.InputSchema.builder()
    .type(JsonValue.from(tool.inputSchema.type))
    .properties(tool.inputSchema.properties?.toJsonValue() ?: EmptyJsonObject.toJsonValue())
    .putAdditionalProperty("required", JsonValue.from(tool.inputSchema.required))
    .build()
```

`type` and `required` are wrapped with `JsonValue.from`. `properties` can be null, and in that case an empty JSON object takes its place.

## The JSON bridge

`toJsonValue()` is a private extension in the client. It renders the kotlinx.serialization `JsonObject` as a string, parses that string with Jackson's `ObjectMapper`, and builds the Anthropic `JsonValue` from the resulting node:

```kotlin
private fun JsonObject.toJsonValue(): JsonValue {
    val mapper = ObjectMapper()
    val node = mapper.readTree(this.toString())
    return JsonValue.fromJsonNode(node)
}
```

## Arguments: model to server

A request from the model to run a tool arrives as a `ToolUseBlock`, called `toolUse` below. Its input is converted to a `Map<String, JsonValue>` with a `TypeReference`, and the map goes to the server under the requested tool name:

```kotlin
val toolArgs = toolUse._input().convert(object : TypeReference<Map<String, JsonValue>>() {})
val result = mcp.callTool(
    name = toolUse.name(),
    arguments = toolArgs ?: emptyMap(),
)
```

Should the conversion yield null, `emptyMap()` is passed, which mirrors the empty-object fallback on the definition side.